**Hand-written converters between two sets of types**

A desktop note-taking app runs its own MCP client to talk to an MCP server on the user's laptop. MCP servers supply tools, prompts and resources. The app uses all three, and its developer maintains a growing file of functions that reshape MCP objects into what the Claude API expects and back again.

Client-side MCP helpers on Claude Platform take over that reshaping. They are SDK helpers that convert between MCP types and Claude API types. Their intended users are developers who run their own MCP client, for example to work with local servers, prompts or resources, which is exactly this app's position.

They differ from the MCP connector, which lets Claude call the tools of remote MCP servers with no client of your own. The note-taking app keeps its client and lets the helpers do the conversion.